People will say some things to software that they hold back from a human coach, and Wondr Health saw this twice. The first sign came from its Zendesk bot, where participants anonymously asked questions they wouldn't put to a person. The second came in testing, when evaluators made similar disclosures to Wonda, the company's AI coach built on Claude. Provided such questions are answered accurately and safely, Anthropic's case study sees in this both previously missing support for participants and a new input into Wondr's care model.